**Choosing a graph type for directed, repeated relations**

"Armstrong commanded Apollo 11" and "Apollo 11 commanded Armstrong" are different edges, so a knowledge graph must record direction. It must also allow more than one edge between the same two entities, since both "launched from" and "operated by" may apply to a pair. The Python pipeline in the Claude Cookbook knowledge graph guide first swaps every relation's source and target for their canonical names using an alias map, then meets both needs with NetworkX's `MultiDiGraph`.

```python
import networkx as nx

G = nx.MultiDiGraph()
```